# Briefing: the Foldscope and custom impact metrics

**Context.** Anthropic's bio-research plugin, in the knowledge-work-plugins GitHub repository, includes a skill called Optimization Function Selection. It guides a scientist toward the two-axis framework, or optimization function, by which a project's impact should be measured. The Foldscope serves as its example of an invention.

**How the Foldscope is scored.** The skill applies a custom metric with one axis labeled "good" and another labeled "people." Functional microscopy earns the Foldscope a MEDIUM for good. Reaching millions of students globally earns it a VERY HIGH for people.

**The verdict.** In the skill's assessment, massive reach times modest utility makes the Foldscope transformative for education. The recommended way to communicate this is the sentence "Democratizes microscopy for global education."

**Why the metric must be stated.** The first of the skill's key principles is that value is in the eye of a belief system, so a scientist should make that belief system explicit. The second is to lead with the chosen metric instead of assuming that others share the same framework. For an invention scored like the Foldscope, leading with the metric means naming good done and people reached at the outset.

**How examples like this are used.** The skill recommends judging impact by comparison instead of in absolute terms, and holds that even a rough comparison beats ignoring impact. A scored case such as the Foldscope gives a researcher with an invention something to compare against. The skill also tells scientists to work actively against the default state of a project, which it describes as irrelevance for a discovery and non-use for a technology.